**Decision guide: should Claude Tag be paired with this Slack workspace?**

Claude Tag puts Claude in a team's Slack channels. If protected health information (PHI) may be present in the workspace, work through these questions first. Claude Tag is not HIPAA-eligible under Anthropic's Business Associate Agreement, so the goal is to keep PHI entirely out of its reach.

**Which plan are you on?** On a Team plan, don't deploy Claude Tag in a workspace where PHI may be present. Team offers name-based blocked channel patterns, and Team plans can't enable HIPAA. Enable switches for individual workspaces and channels, which a channel allowlist depends on, come with the Enterprise plan.

**Does your workspace policy already keep PHI out of public channels?** Claude Tag can run keyword searches over public channels across the workspace, just as any member can. It cannot do so from a channel that has guests or from a Slack Connect channel (one shared with another company), but it can from the other channels it works in. Approving only a few channels therefore protects PHI only when public channels are already free of it. If you can't rely on that policy, pair Claude Tag with a separate Slack workspace that has no PHI.

**Can you keep it out of PHI-bearing channels?** Using its own Slack access, Claude Tag reads full history only in channels it has been added to, and private channels it isn't in stay unreadable. Never invite it to a channel that carries PHI. A member's own request is the exception: once the member allows it, their personal connectors, including Slack, reach whatever their account can.

**Who may approve channels?** On Enterprise, holders of the `Claude Tag Admin` permission can flip the per-scope switches and `Enable Claude Tag in Slack`. Give it only to people trusted to judge a channel PHI-free.